**Q: Are session threads in Claude Managed Agents GA yet? And I assume they're only on Anthropic's first-party API?**

Neither is the case. Claude Managed Agents, session threads included, is a beta feature, and its beta header is `managed-agents-2026-04-01`. It also isn't limited to one platform. Four platforms offer it, each in beta:

- Claude API
- Amazon Bedrock
- Claude Platform on AWS
- Claude Models on Google Cloud (Anthropic managed)

A session thread is the thread in which one agent of a multiagent session does its work, and it carries the same beta status as the rest of Managed Agents.